**The `input` that `claude-opus-5-6` builds from a scheduling request**

`input` is the structured argument object in a `tool_use` block, which Claude fills from natural language so that it fits the tool's schema. Anthropic's tool-using agent tutorial sends `claude-opus-5-6` the message "Schedule a 30-minute sync with alice@example.com and bob@example.com on Monday, March 30, 2026 at 10am." The expected `input` for `create_calendar_event` contains a title, two timestamps and an attendee list, and it omits the optional `recurrence` object. The Python SDK example prints it as:

```text
{'title': 'Sync', 'start': '2026-03-30T10:00:00', 'end': '2026-03-30T10:30:00', 'attendees': ['alice@example.com', 'bob@example.com']}
```